The executive director of a food bank asked her operations manager a blunt question before approving a Claude rollout: could he, as the account's Owner, open up everyone's chats and read them? He didn't know, and he wanted an accurate answer before the staff meeting.

On Claude Team and Enterprise plans, neither Owners nor Admins can browse staff conversations in the app. A few routes do reach conversation content, however, and the organization decides who holds them. On both plans, the Primary Owner can run an organization-wide data export that covers all conversations. Each organization has one Primary Owner, usually the person who set up the account. The operations manager could therefore tell staff that he had no way to scroll through their chats as an Owner, while also telling them that the Primary Owner could export every conversation.